**I assumed the strengths and weaknesses in the legal-clinic memo were Claude's final verdict on the case. Am I wrong?**

Yes, that is mistaken. The memo skill in Anthropic's claude-for-legal legal-clinic plugin lists only what is apparent from the facts and leaves the judging to the student. A strength is a fact that seems helpful, given with the reason, and the student should test it. A weakness is a fact that seems harmful, also with the reason, and the student should assess how serious it is. Where a fact's status turns on state law, the skill adds a flag:

```
[UNCERTAIN: whether [X] is actually a weakness — depends on [State] rule on [Y]]
```